Priya set up her laptop months ago with three plugin catalogs for Claude Code. This morning `claude plugin install` fails for every plugin she tries, whichever catalog it comes from, and she wonders where Claude Code remembers those catalogs.

Claude Code calls these catalogs plugin marketplaces, and it records every marketplace a user has added in a registry file:

```text
~/.claude/plugins/known_marketplaces.json
```

Any plugin command that depends on this registry, `claude plugin install` among them, fails when Claude Code can't use the file. A single damaged registry can therefore break installs from all of her marketplaces together. The error reads either `Failed to load marketplace configuration` or `Marketplace configuration file is corrupted`. With either message, Priya should start by opening `known_marketplaces.json` in `~/.claude/plugins/` and checking its contents.